**The wait tool must stay available**

The wait tool is the tool that Claude calls to wait on async tool calls in the Claude Messages API. In a request that contains a running result (the call is still running) or a late result (sent for an earlier call), the wait tool must be available after the last message. If it isn't available at that point, the request returns a 400 error.